**Q: My Claude Code plugin only works if another plugin is on. How do I declare that, and what if the other one lives in a different marketplace?**

List it under `dependencies` in your `.claude-plugin/plugin.json`. That array names the plugins that must be enabled for yours to work, and each entry takes one of three forms:

- `"name"`, a bare plugin name
- `"name@marketplace"`
- `{ "name": "...", "marketplace": "...", "version": "..." }`

```json
{
  "dependencies": [
    "secrets-vault",
    "log-viewer@team-plugins"
  ]
}
```

A bare name such as `secrets-vault` is resolved against your plugin's own marketplace. For a plugin published elsewhere, name its marketplace with the `@` form or the object form. The object form is also the one with a `version` field.